**What to send as proof of identity, including for SAML**

Daniel's team ships one assistant app to two customers. One customer's staff log in with OpenID and the other's with SAML, and he is unsure what proof of the user's identity to send when asking each company's login system for permission to reach a tool server.

His app is a Model Context Protocol (MCP) client using the Enterprise-Managed Authorization extension. It requests an ID-JAG (Identity Assertion JWT Authorization Grant) from the enterprise identity provider through a Token Exchange (RFC 8693). In that request, `subject_token` carries the Identity Assertion saved at login, and `subject_token_type` carries the assertion's type. For the first customer the assertion is an OpenID ID Token, and for the second it is a SAML assertion.

SAML clients have one more option. They can exchange the assertion for a Refresh Token and send that Refresh Token instead.